**Could someone show a full Python snippet that prints both Claude's reasoning summary and its final answer?**

This uses the Anthropic Python SDK with Claude Opus 5.6. It sets adaptive thinking, where Claude determines how much to think, and sets `display` to `"summarized"`, since this model returns an empty `thinking` field by default.

```python
import anthropic

client = anthropic.Anthropic()

response = client.messages.create(
    model="claude-opus-5-6",
    max_tokens=16000,
    thinking={"type": "adaptive", "display": "summarized"},
    messages=[
        {
            "role": "user",
            "content": "Plan a no-downtime move of a 2 TB orders table.",
        }
    ],
)

for block in response.content:
    match block.type:
        case "thinking":
            print(f"\nThinking summary: {block.thinking}")
        case "text":
            print(f"\nResponse: {block.text}")
```

The loop checks each block's `type`, then reads `block.thinking` for the summary or `block.text` for the answer. If Claude Opus 5.6 skips thinking, only the response prints.